# Briefing: where fallback shows up in beta Messages API usage

Two parts of `BetaUsage`, the usage object in the Claude beta Messages API, concern fallback, and they answer separate questions.

**Did a fallback model serve the response?** The answer is in `usage.iterations`, the per-iteration token breakdown (`BetaIterationsUsage` or null). Each entry there represents one sampling iteration, has its own input/output counts and cache statistics, and is discriminated by `type`. Besides `BetaMessageIterationUsage`, `BetaCompactionIterationUsage` and `BetaAdvisorMessageIterationUsage` (for an advisor sub-inference iteration), the list can hold a `BetaFallbackMessageIterationUsage`. That entry reports token usage for the fallback-model attempt of a server-side fallback request, and its presence is what signals that a fallback model produced the response.

The labelling follows a precise rule:

- When a fallback hop's output is the message returned, the iteration that completed it carries the fallback type in place of `message`. It is the terminal entry of the turn.
- A declined hop is recorded with `message` entries.
- Earlier tool-loop iterations of the serving hop are also recorded as `message` entries.

**What happened to the fallback credit token?** The `fallback_credit` field, a `BetaFallbackCreditUsage` object or null, holds the outcome of the `fallback_credit_token` presented on the request. Every response to a non-batch request that carried the token includes it, whichever of the two redemption modes applied. It is absent in all other cases. Batch items are one such case: they accept a `fallback_credit_token`, ignore it, and return no outcome object.